Yoti and Persona, the third-party age verification providers that Anthropic uses for Claude, are independently audited for SOC2 compliance. They are the companies through which a user of Claude, Anthropic's consumer product, can verify being 18 or over, and the independent audit is part of how user data in that process is protected.